Claude Tag, which is Claude set up as a member of a Slack workspace, takes over follow-up steps in Shahboz Ibragimov's Nakama agent fleet at Anthropic Japan. An agent posts the action item to the Nakama's Slack channel and tags Claude. Claude then reads the thread, checks the rules and terms that apply, lays out the options and drafts what's needed. It tags Ibragimov when a step requires his review or sign-off. Typical items are working out an upgrade path or a purchasing route, or escalating an issue to another team.